The worst night for an event-ticketing support agent to break is an on-sale night, and its developer doesn't want an unattended cluster upgrade to cause it. The agent's sandboxes run on Google Kubernetes Engine (GKE) through the `cma-sandboxes` Helm chart for Claude Managed Agents (beta).

The risk is real: sandboxes can fail after GKE automatically upgrades to the next minor version. The chart therefore requires a maintenance exclusion that blocks minor version upgrades. It also requires GKE 1.35, or else 1.36.3-gke.1767000 or a later 1.36 version.

An exclusion buys limited time. At most, it lasts until support ends for the cluster's minor version. Before the exclusion ends, the developer should upgrade the cluster by hand, following "Upgrading a GKE cluster" in the chart's install guide in the `anthropics/anthropic-cli` GitHub repository.